**Q: If I mistype the name in `ant --profile`, does the Anthropic CLI quietly fall back to the API key in my environment?**

Not from `ant` 2.17.0 onward. With `--profile <name>`, a request ignores `ANTHROPIC_API_KEY`, `ANTHROPIC_AUTH_TOKEN` and `ANTHROPIC_BASE_URL`, and it fails if the named profile (a set of settings and credentials stored on disk) doesn't exist or isn't logged in. The failure is avoided only when `--api-key-stdin` or `--auth-token-stdin` passes a credential. Two cases behave differently. Naming the profile with the `ANTHROPIC_PROFILE` environment variable leaves those three variables in charge, so they still win. And `ant beta:worker` ignores `--profile`, so the flag has no effect on that command.